`validate.py`, in Anthropic's docx skill, runs XSD (XML schema) checks on an edited Word file:

```bash
python scripts/office/validate.py out.docx --original doc.docx
```

Adding `--auto-repair` fixes common issues. When redlining, meaning editing with tracked changes, Claude adds `--author "<the name you redlined under>"`, an option that needs `--original`. The script then reports any text that was changed without a `<w:ins>` or `<w:del>` around it. The skill notes that this mistake is easy to make by accident and invisible in the accepted view.